**Where to learn how to replace script-based hooks with prompt hooks**

A Claude Code plugin author whose hooks run bash scripts, and who wants hooks that are easier to maintain and more flexible, has a guide written for that move from basic command hooks to advanced prompt-based hooks. It is the migration reference inside the hook-development skill of Anthropic's plugin-dev toolkit. The file sits in the anthropics/claude-plugins-official repository on GitHub, at `plugins/plugin-dev/skills/hook-development/references/migration.md`.